During the off-season, a ski resort freezes all of its software configuration, so its developer switched off the weekly read of Claude Enterprise security controls. The reasoning was that untouched settings must give the same answer until winter.

That assumption fails for the Compliance API Security posture endpoint, `GET /v1/compliance/organizations/{organization_id}/security_posture`. It evaluates every control at the time of each call, and a result can change with no setting changed. An end date coming is one such event: a call before that date and a call after it can differ while the organization's settings stay identical. Anthropic changing a recommended value is another.

The weekly job should keep running through the freeze, using a Compliance Access Key with `read:compliance_org_data` or `read:org_audit`, and compare each control's `status` and `rating` with the previous saved response. The reads do not cause the shift, since a call ends no attestation.